"Lay the groundwork" is a part of the Claude Academy course AI Fluency for Scientists (beta). It has learners develop a plan before giving an AI their work, covering how they will collaborate with it and what data they feel comfortable sharing. Learners finish it with an understanding of different approaches for collaborating with AI and with rules for what they want to share.